**Decision guide: where to look for the change behind a prefix check failure**

With preserved thinking on the Claude API (models such as `claude-opus-5-6`), a thinking block fails the prefix check when something before it has changed since Claude produced it. Choose a starting point by what you have.

**Is someone else's proxy or library between your code and the API?** Set its outgoing request next to the one you gave it and look for differences. Report any you find to its maintainer.

**Do you have only a suspicion, in an app that doesn't use Claude Code?** Record the request bodies of one conversation, preferably one that includes a compaction or a tool change. Diff every body against its predecessor, ignoring the turns that are new.

**Did you get the 400 error "The block is bound to a different conversation" without a named change?** Compare the requests by hand. Check whether a compaction block was sent while the messages it summarizes stayed in place.

**Does `input_transformations` contain `prefix_binding_mismatch` entries?** That array comes with the beta header `thinking-binding-controls-2026-08-01`. The first entry's `path` bounds the search: compare `system`, `tools`, and `messages` up to it with their state at the time that block was produced. A list that covers all thinking blocks is a reason to begin with `system` and `tools`.

**Does everything look identical?** Consider content that shifts without your edits: new content behind an image or document URL, or a different tool list from an MCP server. Also check for a thinking block that was omitted, relocated, or restored.

**Are logs missing?** Repeat the request with the beta header and `thinking.block_binding.prefix_mismatch_behavior` set to `"error"`, then read the sentence describing the difference, if the error has one.